For users who needed precise, verifiable answers from data such as a CSV file, Anthropic said in October 2024 that Claude no longer had to depend on abstract analysis alone. It could clean, explore and analyze the data in systematic steps until it arrived at the correct result, an approach Anthropic likened to that of a real data analyst. The Claude.ai feature enabling this, built on Claude 3.5 Sonnet's coding and data skills, was the analysis tool.